**My `code-reviewer` subagent said it couldn't run a command, but my app was never asked about it. How do I find out what happened?**

If that tool runs under the `auto` permission policy in Claude Managed Agents (beta), the server may have denied the call on its own. A denial under `auto` isn't cross-posted to the primary thread, which is the session-level event stream, so your client receives no prompt and no notice there. The subagent isn't stopped either. It gets an error tool result and keeps running.

The denied call's event and its error result appear only on that subagent's own thread. List that thread's events, for example in Python:

```python
for event in client.beta.sessions.threads.events.list(
    thread.id,
    session_id=session.id,
):
    print(f"[{event.type}] {event.processed_at}")
```